Planning an upgrade of Python code that calls the Claude API from SDK 0.x comes down to three questions. Does the code use anything long deprecated, which is now gone? Does it depend on `httpx`, which the SDK has replaced with the fork `httpx2`? Does it run on an interpreter older than 3.10, the new floor? Those three areas are the kinds of change that version 1.x of the `anthropic` package introduced.